**Researching several facets of a question at once**

To investigate many angles of one question concurrently, a lead agent can split the question, hand each piece to its own subagent (a helper agent with a separate context), and combine the answers afterward. In Python the concurrent step can be a single `asyncio.gather` call between the split and the merge:

```python
    facets = await lead_agent.decompose_query(query)

    tasks = [
        research_subagent(facet) 
        for facet in facets
    ]
    results = await asyncio.gather(*tasks)

    return await lead_agent.synthesize(results)
```

These lines form the body of `async def research_topic(query: str) -> dict`, the parallel research example that Anthropic gives in its January 23, 2026 article "Building multi-agent systems: When and how to use them."